Omar, a first-time founder, watched his status checker report nothing for ten minutes, unsure whether the agent was slow or the checker was broken. Anthropic's launch-your-agent skill for Claude Code guards against this when watching Claude Managed Agents sessions. It tells Claude to poll with Python rather than jq, since the embedded system prompt breaks jq:

```bash
BASE=https://api.anthropic.com/v1
H=(-H "x-api-key: $ANTHROPIC_API_KEY" -H "anthropic-version: 2023-06-01" \
   -H "anthropic-beta: managed-agents-2026-04-01" -H "content-type: application/json")
curl -sS "$BASE/sessions/$SESSION_ID" "${H[@]}" -o /tmp/sess.json
python3 -c "import json; d=json.JSONDecoder(strict=False).decode(open('/tmp/sess.json').read()); print(d['status'], [e.get('result') for e in d.get('outcome_evaluations',[])])"
```

The skill also tells Claude to run the first poll in the foreground and confirm it parses before backgrounding the loop, because a poller that fails silently on every iteration looks like a run still in progress. It notes that runs of 8–10+ minutes are normal, so a long wait with a working poller is expected.